**Q: My new public helper in the Anthropic Java SDK builds a JSON schema from a `Class`. It takes a `JsonSchemaLocalValidation` argument, so its position in the signature doesn't matter, right?**

Position matters. The repository-specific rules in REVIEW.md of anthropics/anthropic-sdk-java cover any public function that derives a JSON schema from a `Class`. Reviewers report it as Important in three situations: it has no `JsonSchemaLocalValidation` parameter, it has one that is not the last parameter, or it has one that does not default to `JsonSchemaLocalValidation.YES`. Having the parameter satisfies only the first requirement. To pass review under this rule, your helper needs `JsonSchemaLocalValidation` at the end of its parameter list with `JsonSchemaLocalValidation.YES` as the default value.